**Where to find a container's ID and expiry**

A developer who wants to continue working in the container where an Agent Skill ran needs its identifier, and may also want to know when it expires. The Claude Messages API returns both in the response to the request that used the Skill. The identifier is the field `id`, and the timestamp is the field `expires_at`. These two fields live together on the response's `container` object, so Python SDK code reaches the identifier through `response.container.id`.